**Keeping Bash from running when the policy check fails (TypeScript)**

To keep a Bash call from going ahead when your policy-check callback fails, register the callback under `PreToolUse` in the `hooks` field and add `onFailure: "block"` to the matcher. This needs TypeScript Claude Agent SDK v0.3.317 or later. The `Options` type comes from `@anthropic-ai/claude-agent-sdk`, and `checkPolicy` is your function. Python, from v0.2.177, passes `on_failure="block"` to `HookMatcher` inside `ClaudeAgentOptions`.

```typescript
import type { Options } from "@anthropic-ai/claude-agent-sdk";

const options: Options = {
  hooks: {
    PreToolUse: [{ matcher: "Bash", hooks: [checkPolicy], onFailure: "block" }]
  }
};
```